# What each size and digest measures in the Compliance API

A checksum helps only when you know which bytes it covers. The Compliance API for Claude Enterprise organizations supplies three such references for claude.ai files and artifacts.

For a file, the fields `size_bytes` and `md5` are measured on the content that claude.ai stored. A user's local copy may therefore not match them. The file name and `mime_type` can still name the uploaded format, so determine the format by examining the bytes you receive.

The file content response adds a header. It is a binary stream, always sent with `Transfer-Encoding: chunked`, and `Content-MD5` gives the digest of the served bytes in base64, following RFC 1864. The response also carries `Content-Type`, the recorded MIME type, which for extracted text can name the original document format, and `Content-Disposition: attachment; filename*=utf-8''<percent-encoded filename>`, the RFC 5987 form used for all names.

Artifacts, the versioned documents that the assistant writes in a chat, work differently. Download artifact content takes a `version_id` from the `artifacts` array, since each revision has one and the stable `id` is not what you pass. It answers with a JSON object in which `content` is exactly that version's text, alongside `title` and `artifact_type`. Get artifact metadata calculates `size_bytes` and `md5` over the UTF-8 encoding of that text. Hashing the entire JSON body measures the wrong bytes.

```python
import base64, hashlib

def file_matches_header(body: bytes, content_md5: str) -> bool:
    return base64.b64encode(hashlib.md5(body).digest()).decode() == content_md5

def artifact_bytes(artifact_response: dict) -> bytes:
    return artifact_response["content"].encode("utf-8")
```

In this Python sketch, the length and MD5 of `artifact_bytes(...)` are the values to compare with the artifact's metadata.